A security analyst at a media company hears that the developers want AI agents acting on their projects. Her concern is practical: if an agent changes something, she needs to tell which agent did it, under what rule, and whether there is a record to look at afterward.

GitLab's Claude Marketplace listing answers under the heading "Watch every agent's action." It says each agent action in GitLab carries three things: an identity, a policy path and an audit record. These line up with her questions about who acted, which policy applied, and what was logged. The listing states the purpose as letting platform and security teams see, attribute and control what agents do. It names security teams as one of the two intended audiences, so by GitLab's description the capability is meant for her role as well as for platform engineers.